**We run Claude through Amazon Bedrock. Can we use the SDK's automatic tool loop?**

*Our team is on Bedrock, and one service goes through bedrock-runtime. I figured that since it's all AWS, we'd get the automatic loop for plain messages and for Managed Agents alike. Right?*

Half right. The feature you mean is the tool runner in Anthropic's SDKs, which runs tools when Claude calls them and keeps conversation state. On Amazon Bedrock and on Amazon Bedrock (bedrock-runtime), it is supported with the Messages API, in beta, for all models. Managed Agents is not listed as a supported API for the tool runner on either one.

The AWS offering that lists both APIs is Claude Platform on AWS, a separate platform, where Messages API and Managed Agents support are both in beta.